**A teammate's weather agent sends only the `tool_use` block back to the Claude API along with the tool output. Thinking is on. Should I flag this in review?**

Flag it. When a request returns tool results, it has to include every thinking block from the turn in progress. That covers ordinary `thinking` blocks and also `redacted_thinking` blocks, which hold encrypted data with no text and appear when part of the reasoning is redacted for safety.

The fix is less code, not more. Take the whole `content` of Claude's response, add it to `messages` as one assistant message without changing anything, and put the tool results after it. Picking out blocks by hand is how required ones go missing, and editing, reordering or dropping part of a run of thinking blocks returns a 400 error.